`toolSearchEnabled` is a boolean managed-configuration key of Claude Desktop on third-party (3P) deployments, available since version 1.21459.0 and shown in the app as "Enable tool search". With tool search on, Claude loads the definitions of MCP (Model Context Protocol) tools only when it needs them, which saves context. The key has no effect on the Claude API. It also has no effect on Vertex AI, Bedrock or Bedrock Mantle when no base URL is set for the provider.